**`next(e)` and the middleware chain in Claude Code mods**

`next(e)` calls the next handler for the event `e` from inside a Claude Code mod hook, and it resolves to the result. The handlers for an event form a middleware chain, so the next handler is one of two things. It is another mod's hook, or, at the end of the chain, it is Claude Code's own behavior. This JavaScript hook captures the resolved result and returns it:

```javascript
on('tool.call', async ($, e, next) => {
  const result = await next(e)
  return result
})
```